**"Connect Meta": prerequisite for `quickdesign meta`**

"Connect Meta" is the step in the QuickDesign web app that links a user's Meta (Facebook) account to QuickDesign. It is an app-side OAuth authorization, and the QuickDesign CLI has no flow of its own for it. Every `quickdesign meta` subcommand depends on this connection. When it is missing, the CLI reports `No valid Meta access token found`. The fix is to open app.quickdesign.io/deploy-meta, complete "Connect Meta", and run the command again.